Every fresh connection made through Dynamic Client Registration (DCR) registers a new client. For that reason the auth reference in Anthropic's mcp-server-dev plugin steers high-volume directory entries toward either Anthropic-held credentials or a Client ID Metadata Document (CIMD), and it favors CIMD over DCR for directory entries in general. DCR still works: Claude's MCP client supports it under the type name `oauth_dcr`, alongside `oauth_cimd` for CIMD.